After Claude loses access to a service such as `billing.example.com`, the API key behind that access remains valid, and anyone holding a leaked copy can still use it until it is revoked at the billing service. What ends, within roughly a minute, is only Claude's ability to use the key from Slack. That is the effect of deleting a Claude Tag Bundle credential with the Claude Tag API (beta, limited to Claude Enterprise organizations).